# Timeline of One Request: Where Fetched Content Travels with Claude's Web Fetch Tool

Three parties take part when web fetch runs on the Messages API: the application, the Claude API, and the website that publishes the page. This timeline follows a request to `claude-opus-5-6` in which a user pastes the URL of a conference report and asks for its conclusions.

**Before the call.** The application lists a `web_fetch` tool in the request's `tools`. Without that entry, a Messages API request has no web fetch.

**Decision.** Claude weighs the prompt and the URLs available to it and determines that a fetch is needed.

**Retrieval.** Web fetch is a server tool, which means that the API does the work during the request. It retrieves the full text at the URL and inserts the result into the conversation. If the report is a PDF, the content is returned as base64-encoded data and processed like a PDF document attached directly.

**Answer.** Claude analyzes the content and replies, with citations as an option. The application has run nothing and sent no `tool_result`.

**A possible pause.** If Claude calls web fetch and one of the application's own client tools in the same group of parallel tool calls, the response arrives with `stop_reason: "tool_use"` before the fetch has run. The API performs the fetch once the client `tool_result` blocks come back.

**What each side holds afterward.** The fetched content is returned to the application in the API response. The site's publisher might keep request data, such as the fetched URL and request metadata, according to its own policies. That possibility stands even though web fetch is eligible for Zero Data Retention (ZDR), an eligibility that has restrictions for Covered Models and, by default, excludes `web_fetch_20260209` and later versions from Legacy ZDR and EFS ZDR.